**Offering a file download from a sandboxed MCP widget**

A plain `<a download>` link fails in an MCP app widget, the interactive UI rendered inline in chat, because the sandbox around its iframe blocks it. The host has to carry out the download. The widget supplies a file name, a MIME type such as `"text/csv"`, and the file's content encoded as a base64 string. In the messaging reference of Anthropic's `build-mcp-app` skill (`mcp-server-dev` plugin), the `@modelcontextprotocol/ext-apps` method for the job is `app.downloadFile`; here `csv` holds the CSV text.

```js
app.downloadFile({
  name: "export.csv",
  mimeType: "text/csv",
  content: btoa(unescape(encodeURIComponent(csv))),
});
```